The "Yes (qualified)" rating in Anthropic's feature eligibility table tells a Claude API organization that a feature can be used under its legacy zero data retention (Legacy ZDR) arrangement. Such a feature retains a minimal, documented set of technical data, never your prompts or Claude's outputs. Structured outputs is one example: only the JSON schema is cached, for up to 24 hours since last use.